**The `coinbase` skill**

`coinbase` is one of the two skills in the Coinbase plugin listed in the Claude marketplace. It finds the right Coinbase product and loads that product's workflows. The plugin's listing says to start with it in three cases: Coinbase setup, product selection, and requests that could use more than one product. Connections are handled by product-specific skills.